A second-line support specialist at a design software company has ten minutes to write up a confirmed bug for the developers. He can't include everything and wants to know which part matters most to the people who will fix it.

According to the customer-escalation skill in Anthropic's customer-support plugin, the answer is reproduction steps, the sequence of actions that makes the bug appear. Its best practices say to include them for bugs because "this is the #1 thing engineering needs."

The skill also describes good steps. They start from a clean state, use exact inputs, dates and IDs, and note the environment, such as browser, OS and plan level. They say how often the bug occurs, attach evidence like exact error text, and record what has been ruled out. "Click the Export button in the top-right of the Dashboard page" is its example of a specific step, compared with "try to export."